Twelve agents share one self-hosted Claude Managed Agents server at a game studio, and the administrator keeps a spreadsheet to track which sites each may read. He would rather set the rules once for all of them.

Three server settings limit the `web_search` and `web_fetch` tools for every agent:

- `web_tools.allowed_domains` limits agents to the listed domains and their subdomains.
- `web_tools.blocked_domains` blocks the listed domains and can't be combined with allowed domains.
- `web_tools.max_content_tokens` limits how many tokens of each fetched page the model reads.

He adds the settings that he wants and applies the change. Adding any one of them also turns web tools on, even though they are off by default, so a limit added in advance opens web access too. He should first confirm that the inference provider supports the tools, and expect that queries and URLs can carry session text to the search service and the sites read.